An astronomy club's observing planner runs as an agent on the Claude API. For each target, it asks Claude to rewrite coordinates in another format, then to match a catalog number to a row in the club's table, then to add up exposure times. Members wait through three model calls for this.

None of those steps needs a model. A format conversion, a lookup by key and arithmetic are all work that application code can do itself. In a multi-turn agent, the number of calls is often the largest part of the delay, because each call pays its own time to first token. Sending such steps through Claude adds that wait and gains nothing.

The fix is to move all three into ordinary functions and call Claude only for the part that takes judgment, such as choosing targets. The changed loop should still be run against the app's eval.